**Q: After hitting an ordering error, I've been sending late async tool results to Claude in messages with nothing else in them. Is that required, or may I include a screenshot and a comment?**

It isn't required. In the Messages API, a `user` message can hold a late result (a `tool_result` that follows the call's earlier running result) together with text or an image, provided the `tool_result` blocks lead and everything else trails them. Put the result first, then the screenshot and the comment. Reversing that order returns the 400 error `` `tool_result` blocks must come before other content ``. Keep the extras out of a separate `user` message directly before the result, since the API merges consecutive `user` messages.